**Q: Am I right that the remove-user response in Anthropic's organization API always reports the same `type`, so I can match on it safely?**

Right. In the Users API of Anthropic's organization API, the `UserRemoveResponse` object has a `type` field that gives the deleted object type. For Users, that value is always `"user_deleted"`, which is also the field's default. The object additionally has a `user_id` string holding the ID of the User:

```
type: "user_deleted"
user_id: string
```

So `type` tells you what kind of object was deleted, and `user_id` tells you which User it was. The removal itself is done through the Remove User endpoint, `DELETE /v1/organizations/users/{user_id}`.